A software company runs a live support chatbot on the Claude Messages API and also needs to summarize a year of old tickets. Worried that the backlog will crowd out customer chats, the developer wrote a throttle that sends a few summaries per minute at night.

Moving the backlog to the Message Batches API, which processes Messages requests asynchronously, removes that concern. Batch usage has no effect on Messages API rate limits, so the summaries do not eat into the chatbot's allowance.

Batches have limits of their own, of two kinds. One is a rate limit on HTTP requests. The other caps how many requests can be waiting for processing. The developer can drop the home-made throttle and pace batch submissions against those two limits.